**Is a blocked attestation save a bug?**

If the message on screen concerns the attestation's comment, the block is intentional. A comment that you are unable to see might be deleted if the save went through, so claude.ai's Security posture page stops the save. Read the message before drawing this conclusion, because the same page also rejects saves for unrelated causes and words those rejections differently. Only a message about the comment identifies the refusal as the protective, comment-related kind.